Update session requests that change nothing still have an effect on a self-hosted Claude Managed Agents server: when an administrator sends one, the session's idle time resets. Each session that is idle or `paused` needs its own request. If the agent is paused, hold the requests until its status is `paused` rather than `pausing`, and send them just before the unpause.